The kind of secret decides how it is stored in a Claude Managed Agents vault. In the examples from the launch-your-agent skill's API reference, a bearer token for an MCP server uses `static_bearer` with `mcp_server_url` and `token`. OAuth access to an MCP server uses `mcp_oauth`, with `mcp_server_url`, `access_token`, `expires_at` and `refresh`. A key supplied as an environment variable uses `environment_variable`, shown here with `limited` networking:

```json
{"auth":{"type":"environment_variable","secret_name":"NOTION_API_KEY","secret_value":"...",
 "networking":{"type":"limited","allowed_hosts":["api.notion.com"]}}}
```

These three values are the credential's `auth` types.